**Q: I was already paying for Claude during the Claude 4 Invite Sweepstakes. If I'd won, wouldn't I have lost the time left on my subscription?**

You would have been refunded for it. Under the rules of Anthropic's 2025 Claude 4 Invite Sweepstakes, winners who were current subscribers received a pro-rata refund, meaning a refund in proportion to their remaining subscription time. Winners who were non-paying users received the prize subscription at no cost. In both cases the prize was the same: four months of the Claude Max 5x Plan, approximately $400 in value, limited to one per person and not transferable or substitutable by the winner.